**My executor drops every call after the first**

*Our worker handles exactly one computer action, posts the result, and waits. Responses keep arriving with three or four actions. Is there a request setting for this, or must I rewrite the loop?*

A request setting covers it. With the `computer_toolset_20260801` toolset, models such as Claude Opus 5.5 often return several member `tool_use` blocks in one turn, known as a batch action. For an agent loop that can run only one action for each round trip, set `disable_parallel_tool_use` to `true` inside `tool_choice`. Each turn then contains at most one computer toolset member `tool_use` block.

Note where the flag lives: it is part of `tool_choice` on the Claude API request, not one of the four parameters of the toolset entry.